Two agents can refer to the same newest build of a skill and still be treated as mismatched once self-hosted Claude Managed Agents runs a release later than 0.17.0. If a subagent gives the version as a number and its coordinator writes `latest`, no session starts. Settling on one value and pointing the coordinator at the subagents that now carry it satisfies the rule that skill versions must match.